`pip install anthropic` is the command that installs the Python SDK for the Claude API. The package on the command line and the module in code share one name, so after installation a script loads the SDK with `import anthropic`. Client classes such as `anthropic.Anthropic` are then reached through that module.

```bash
pip install anthropic
```

```python
import anthropic

client = anthropic.Anthropic()
```